**I want to index Safety Case Transcripts without storing prompt text. Which fields describe the message?**

A Transcript in Enterprise Frontier Safeguards (beta) is a readable JSON copy of one message in a Safety Case. Apart from `request` and `response`, it has six fields:

- `id` is the message ID.
- `request_time` is when Anthropic recorded the message.
- `source` says where the message came from.
- `schema_version` is the version of the format.
- `organization_uuid` identifies the organization that sent the message.
- `workspace_uuid` identifies the workspace that sent it.

Take care with the last one. It holds the workspace's UUID, not the ID that starts with `wrkspc_`, and it's `null` when the message names no workspace. Make that column nullable.